**How do I print Claude's reply as it's being written, using Python?**

*I'm new to the Claude API. My script sits silent until the whole answer is ready. Can the words show up as they're generated?*

Yes, that's streaming. In the Claude API Python SDK, open `client.messages.stream()` in a `with` block and loop over `stream.text_stream`, which hands you the reply's text piece by piece:

```python
with client.messages.stream(
    model="claude-opus-5-6",
    max_tokens=64000,
    messages=[{"role": "user", "content": "Write a story"}]
) as stream:
    for text in stream.text_stream:
        print(text, end="", flush=True)
```

Here `client` is your SDK client. The `end=""` argument stops Python from adding a newline after each chunk, and `flush=True` pushes each chunk to the terminal right away.